Workload Identity Federation is among the ways to authenticate the `ant` CLI, the Claude API's command-line tool, other than the browser-based `ant auth login`. The options also include an API key and Google Cloud credentials for Claude Models on Google Cloud (Anthropic managed). These alternatives matter on a host without a browser, or whenever a developer wants to authenticate another way.